Writing a setup checklist for a ferry operator's IT team, a developer wants one line for each kind of traffic that his approval service should receive: staff questions, Claude's tool actions and uploads. He has assumed that a single switch covers all three.

In Inference hooks, the Claude Enterprise feature that asks an organization's AI security server for allow or deny verdicts, each hook event depends on its own organization settings:

- `prompt` requires **Check prompts and tool calls**, which is on by default.
- `tool_call` requires **Check prompts and tool calls** together with **Validate tool calls**.
- `file` requires **Check files**. File checks are in beta and cover only some uploads on claude.ai.

His checklist therefore names three settings. It should also warn that turning off **Check prompts and tool calls** removes both `prompt` and `tool_call` events, even when **Validate tool calls** is on.